**From the outside in: the layers of a RAG message in the Anthropic Go SDK**

Go code that sends retrieved text to the Claude API nests four layers, and reading them in order makes the literal easier to write from memory. The technique is retrieval-augmented generation (RAG), in which an application finds relevant text and gives it to Claude along with a question.

```go
anthropic.NewUserMessage(
    anthropic.ContentBlockParamUnion{OfSearchResult: &anthropic.SearchResultBlockParam{
        Source:    "https://docs.example.com/auth",
        Title:     "Authentication",
        Content:   []anthropic.TextBlockParam{{Text: "Send the API key in the Authorization header."}},
        Citations: anthropic.CitationsConfigParam{Enabled: anthropic.Bool(true)},
    }},
    anthropic.NewTextBlock("How do I authenticate?"),
)
```

*Layer one, the message.* A single call to `anthropic.NewUserMessage` holds the whole prompt. The block with the retrieved passage is its first argument, and the question, built with `anthropic.NewTextBlock`, follows it.

*Layer two, the union.* The first argument is an `anthropic.ContentBlockParamUnion`. Filling in its `OfSearchResult` field makes the value a search result block. That field expects a pointer, which explains the `&` in front of the struct literal.

*Layer three, the search result.* The struct `anthropic.SearchResultBlockParam` describes one retrieved item. Two strings label it: `Source` records the origin of the text, here `"https://docs.example.com/auth"`, and `Title` gives it a name, here `"Authentication"`. The `Citations` line enables citations for the item.

*Layer four, the passage.* The retrieved words sit deepest. `Content` has the type `[]anthropic.TextBlockParam`, a slice of text blocks, and the words themselves go in the `Text` field of an element. The doubled braces in the code come from this shape: the outer pair encloses the slice and the inner pair encloses its one element.